**Cutting off access to EFS records**

A platform running Claude on Google Cloud with Enterprise Frontier Safeguards (EFS, beta) may want a way to shut off access to its records, the encrypted copies of prompts and responses kept in its Cloud Storage bucket. That control comes with a cost: using it also halts the requests of the platform's end customers. The way to get it is to create your own encryption key during storage setup and disable that key when needed. EFS doesn't require such a key.